**Newbie question: why does the Python token request for Okta-to-Claude federation send `"scope": "anthropic.access"`? Could I drop that line?**

Keep it. Okta refuses any `client_credentials` request that lacks a granted scope, and without Okta's JWT there is nothing to exchange with Anthropic in Workload Identity Federation. Your custom authorization server therefore needs at least one scope that the service app can request. `anthropic.access` is an example name; send whichever scope you granted. An access policy rule must also allow the app to request it.

```python
response = httpx2.post(
    f"{os.environ['OKTA_ISSUER']}/v1/token",
    data={
        "grant_type": "client_credentials",
        "scope": "anthropic.access",
        "client_assertion_type": "urn:ietf:params:oauth:client-assertion-type:jwt-bearer",
        "client_assertion": build_signed_client_assertion(),
    },
)
```

Here `build_signed_client_assertion()` is your own helper, which signs the assertion with the Okta app's private key.